Midway through a long agent run on an astronomy-club observation logger, a contributor pushes a new skill for writing release notes to the project's GitHub repository. The running agent shows no sign of having it, though it picked up the older skills at launch.

Claude Managed Agents (beta, header `managed-agents-2026-04-01`) loads skills as a side effect of mounting a repository. When a session lists a `github_repository` resource, any skills stored in the `.claude/skills` directory at the repository's root are loaded too.

Discovery happens once for each session, and it uses the repository state that was checked out when the session started. A skill added afterwards is not discovered by that session. The contributor confirms that the skill sits in the root `.claude/skills` directory on the branch or commit being checked out, then creates a new session.